**Q: I disabled one of our organization's Claude API keys last week. Is there an API call to switch it back on, or do I have to make a new one?**

A key that is only disabled can be switched back on. The Claude API's beta organization API has an Enable API Key endpoint for this purpose:

```
POST /v1/organizations/api_keys/{api_key_id}/enable
```

Put the key's ID in the path where `{api_key_id}` appears. The call turns the disabled key back on, and its `status` becomes `active`.

Check the key's state first, because the endpoint has limits. It cannot revive a key that has been archived or has expired. If the disabled key is an Admin API key, it can be turned back on only in the Console.